**Should I use pip or uvx for the Python MCP servers?**

*I've used pip forever and want to try the Git server. Is pip okay, or is there a preferred route?*

Both work for Python-based Model Context Protocol (MCP) reference servers, and `uvx` is the recommended one. With `uvx`, the Git server takes a single command:

```bash
uvx mcp-server-git@2026.11.27
```

With `pip`, you install the package and then run the module:

```bash
pip install mcp-server-git==2026.11.27
python -m mcp_server_git
```

Each route pins an exact version, `uvx` with `@` and `pip` with `==`. The package name has hyphens, while the module name has underscores. Check PyPI for the current version and update the pin when a security fix is released. The pin doesn't cover the package's dependencies.